Minutes for a city council's meetings are produced by a tool on the Claude API. The slowest jobs take far longer than the rest, and an engineer proposes launching a duplicate attempt for any job that passes a deadline.

Whether that hedged request, a second attempt with the first finisher kept, will help depends on why those jobs are slow, so the engineer should find that out first. Hedging is expected to help mainly where slowness comes from stalls or sampling variance: the same short meeting usually finishes quickly but occasionally drags. If the slowest jobs turn out to be the six-hour budget sessions, they are slow because they are long, and the second attempt is long too. The tool would pay for another attempt and gain little.

Where stalls are the cause, hedging still applies only to operations safe to run twice.